A minimal eval for preserved-thinking fixes on the Claude API has three parts, and it is built when a fix affects behavior and no eval exists. The first is a frozen set of 20-30 real captured conversations. The second is whichever per-conversation judgment is cheapest for the workload: golden outputs to diff against, a short rubric, or an automated checker. The third is a runner that replays one configuration and reports pass rate beside break share, the portion of conversations whose thinking blocks were invalidated on a model such as Claude Mythos 5.2.